**Q: `--config` plus `--header` works for me with `mcp-inspector --cli`, but the same pair is refused in the web client. Why the difference?**

The MCP Inspector's web client is stricter on this point. When you give it a file through `--catalog` or `--config`, it rejects `--header` (HTTP headers for an HTTP/SSE server) and `--protocol-era` (the protocol era to negotiate). The CLI and TUI accept those two flags next to a file and apply them on top of the file's settings.

```bash
# accepted: the TUI layers the header over the file's settings
mcp-inspector --tui --config ./servers.json --header "X-Team: qa"

# rejected by the web client
mcp-inspector --web --config ./servers.json --header "X-Team: qa"
```

To use either flag in the web client, name an ad-hoc server in place of the file.